The Amass Connector, Amass says, gives Claude a unified biomedical knowledge layer in place of searches run against individual databases. Within that layer, entities are linked across sources. Amass claims three results from this linking: richer retrieval, evidence synthesis and scientific reasoning, each delivered with full source attribution. The connector is listed in the Claude marketplace.